**Q: If I allow imports in Claude Desktop, does everything a user brings in start running right away?**

No. In Claude Desktop on 3P (third-party deployments), `claudeAiImport.enabled` (boolean, default false) lets users go to Settings → Import & export and import a Claude.ai data export, earlier sessions on the device, or another device's Claude Desktop export, which they confirm is their own.

Memory and some app preferences apply at once. Artifacts other than live artifacts (interactive pages) come where users can list and open them, unless that type's setting is off. Tasks, plugins, and skills arrive turned off, and local MCP servers start when the user adds them in a dialog. Each of those four needs its setting on: `scheduledTasksEnabled`, `userPluginUploadsEnabled`, `skillCreationEnabled`, and `isLocalDevMcpEnabled`.